**Q: If one of my three upload targets has a bad header, Claude just skips that file and sends the other two, right?**

No. For an upload, Claude refuses your MCP server's whole response, including the targets for the other files. This applies when a target's host, query, header, or field breaks a rule of file transfers for Claude connectors, which use the experimental `io.modelcontextprotocol/files` extension. A target is the object that says where Claude sends or gets one file.

Downloads behave differently. When a download target breaks a rule, Claude either leaves that target's file out of the result or replaces the result with an error. Skipping only the bad file is therefore one possible outcome for downloads, but you can't count on it, and it isn't what happens for uploads.